`doc-ask`, the form block that poses a decision in the html-plan plugin from Anthropic's claude-plugins-community repository, treats its first `<p>` as the question. That question is 15 words at most. The names given to its controls must be unique on the page, so a name such as `retry` belongs to a single decision.

```html
<doc-ask id="retry">
  <p>Should a failed send retry on its own?</p>
  <label><input type="radio" name="retry" value="3" checked> Yes, 3 times, 5 minutes apart</label>
  <label><input type="radio" name="retry" value="no"> No <small>the user presses “Try again”</small></label>
</doc-ask>
```